The `Anthropic` namespace holds `AnthropicClient`, the entry point of the Anthropic C# SDK for the Claude API. Two lines import the namespace and create the client:

```csharp
using Anthropic;

AnthropicClient client = new();
```

That one type serves both kinds of message call. Non-beta requests go through `client.Messages` with types from `Anthropic.Models.Messages`, and beta requests go through `client.Beta.Messages` with types from `Anthropic.Models.Beta.Messages`. Created this way, the client resolves credentials from the environment: `ANTHROPIC_API_KEY`, or `ANTHROPIC_AUTH_TOKEN`, or an `ant auth login` profile.